Marta runs a small catering business and talks with Claude on Claude.ai most days. One conversation is about a wedding menu, the next is about supplier emails, and another is about the wording of a spring price list. After a few weeks the chats feel scattered, and she wishes her work with Claude had more order and took less effort.

The feature that fits her need is Projects, which is part of Claude.ai. Projects can streamline a user's workflow with Claude, and its purpose is to make conversations more organized and more efficient. Those are the two things Marta is missing. Since she already works in Claude.ai, Projects is the feature for her to look at, and Claude Academy's tutorial "Intro to Projects" teaches how it can streamline a workflow like hers.